Eleven out of 44 skills are workflows, meaning they link other skills in a chain and stop for approval at each step; close-month and plan-payroll are two examples. The full set divides into seven groups. Finance is largest with 12 skills, Sales & leads and Marketing have 8 each, Operations & hiring and Setup & building have 5 each, Customers & proposals has 4, and Briefings has 2. These counts describe Anthropic's Small Business plugin for Claude.